A general counsel at a mid-sized manufacturer has fourteen lawsuits open at once. Three outside firms send updates in different formats, a demand arrived last week, and she keeps the due dates in a spreadsheet that she no longer trusts. She wants one place in Claude where all of it is managed together.

Litigation Legal, a plugin listed in the Claude marketplace at claude.com/marketplace/plugins/litigation-legal, addresses this kind of load. Its listing says that it manages the litigation portfolio, meaning the whole set of disputes that a lawyer is responsible for. Five things are named as part of that portfolio: matters, deadlines, holds, demands and outside counsel. Her cases, due dates, new demand and three firms each fall under one of those headings. The listing page carries an "Add to Claude" link, which opens in a new tab.